**How to Check for a Cold Cache, Following the Fictional Incident INC-2190**

A cold cache is a cache that has been emptied, so requests that it normally answers go to the slower store behind it. The steps below draw on INC-2190, an invented inventory latency incident dated 2026-03-03. It is one of the sample past-incident write-ups in the `memory-seed/incidents` folder of "Ship Your First Managed Agent", a workshop in Anthropic's cwc-workshops GitHub repository that uses a fictional e-commerce stack.

1. **Do not wait for errors.** The failure in INC-2190 produced none. Requests were only slow, which the write-up says makes the problem easy to miss.

2. **Count the cache hits in the logs.** During the incident, `cache_hit` lines fell to zero.

3. **Look at traffic to the backing database.** Queries that the cache normally absorbs begin to show up on every request. In INC-2190, `sku_stock` queries went from almost none to about 1/s.

4. **Find what emptied or bypassed the cache.** Here the cause was a Redis restart during maintenance, which cleared the SKU availability cache. Lookups fell through to the ledger aggregate on `db-inventory`, which takes 200 to 500ms uncached.

5. **Record the incident.** INC-2190 is laid out as root cause, how the problem was spotted, fix and lesson. Its fix entry notes that the cache refilled by itself in about six minutes.

The lesson entry explains why these checks matter for the fictional inventory service: SKU availability is fast only because of its cache, and anything that bypasses the cache turns a 40ms endpoint into a 500ms one.